**`target["type"]` in a Python click handler**

`target["type"]` separates the two forms of click target in the Claude API's browser use tool (`browser_toolset_20260801`). The value `"ref"` means an element reference, stored under `ref` and originally produced by `read_page` or `find`. The other form is a viewport coordinate with `x` and `y`. A handler has to support both, as this stub does:

```python
def click(target):
    if target["type"] == "ref":
        return f"clicked {target['ref']}"
    return f"clicked at ({target['x']}, {target['y']})"
```